**Defining cloud, network and package settings once for many agent runs**

To set up a cloud configuration that several Claude Managed Agents runs can share, a developer creates one object and reuses it, with no version number to track. From the command line, the `ant` CLI does it in one step:

```bash
ant beta:environments create --name "<name>-env" --config '{type: cloud, networking: {type: unrestricted}}'
```

Over HTTP, the equivalent is `POST /v1/environments`, whose `config` can also list packages, for example `"packages":{"pip":["pandas"],"npm":[]}`. The reusable, unversioned object that either route produces is called an environment.